**Admin here. Where's the toggle for Design and Slides in Claude Desktop 3P?**

Open the Enterprise Admin Console and go to Organization settings > Desktop 3P > Capabilities. Turn on Artifacts first, and then turn on Design, Slides, or both. You can choose just one of the two. These steps enable Design and Slides, the features for making designs and slide decks with Claude, for your organization's users of Claude Desktop on third-party (3P). Once they are on, users can ask Claude for a deck or a design like a wireframe and edit the result in the artifact.